To show an alert from a listener (an event-driven script in the TypeScript email-agent demo, anthropics/claude-agent-sdk-demos), a frontend gets to know which listener fired, what it said, how urgent it is and when it happened. The Listeners specification carries these in `listenerId` and `listenerName`, `message`, `priority` (one of "low", "normal" and "high") and `timestamp`. Details of a related email may be included or left out, in this shape:

```typescript
email?: {
  id: string,
  from: string,
  subject: string
}
```

The WebSocket message with these fields has `type: "listener_notification"`.